During code review for a film-recommendation service, one engineer flags a teammate's Python scoring line. It multiplies vectors with a bare dot product, and she believes it must also divide by their lengths to count as cosine similarity.

For Voyage AI embeddings the division changes nothing. These vectors, which represent text numerically, are normalized to length 1, so dot-product and cosine similarity produce the same result. The dot product is also quicker to compute. Claude Platform's embeddings guide covers Voyage AI because Anthropic has no embedding model.

```python
import numpy as np
import voyageai

vo = voyageai.Client()

plots = ["A crew repairs a failing space station.", "Two rival bakers fall in love."]
doc_embds = vo.embed(plots, model="voyage-4", input_type="document").embeddings
query_embd = vo.embed(["astronaut survival story"], model="voyage-4", input_type="query").embeddings[0]

similarities = np.dot(doc_embds, query_embd)
```

The plain `np.dot` call gives each `voyage-4` plot vector its score against the query, so the line can stay as written.